Feature Lifecycle and Deprecation is the process that the Model Context Protocol (MCP) follows when a feature is removed from the protocol. The design principle "stability over velocity" describes removal as nearly impossible for a protocol as widely adopted as MCP, which is why additions are treated as permanent commitments. When removal does happen, it goes through this process.